Which request rules stay the same on an upgrade to the 5.2 models? Thinking remains adaptive and can't be switched off, and `high` is still the default effort level. Assistant prefill and forced tool choice are still rejected, sampling parameters (`temperature`, `top_p`, `top_k`) still stay out of the request, and organizations with customer-managed encryption keys (CMEK) still have no structured outputs. The 30-day data retention requirement continues as well. Claude Fable 5.2 and Claude Mythos 5.2 carry all seven of these over from Claude Fable 5.1.